`"default_config": {"defer_loading": true}` on an `mcp_toolset` turns on deferred loading for one Model Context Protocol (MCP) server's toolset in the MCP connector (beta) of the Claude Messages API. It is worth considering, together with the Tool search tool, when a setup reaches dozens of tools across several servers. The combination surfaces only the tools relevant to each query.

```json
{
  "type": "mcp_toolset",
  "mcp_server_name": "mcp-server-2",
  "default_config": {"defer_loading": true}
}
```